**Can I record why a tunnel token was rotated?**

*When someone on my team rotates a tunnel's connector token through the Claude API, can they attach a note? And is a body required at all?*

Yes, a note is possible. The Rotate Tunnel Token endpoint (`POST /v1/tunnels/{tunnel_id}/rotate_token`) accepts one optional body parameter, `reason`. It is free text explaining the rotation, and it is recorded for audit. The value can be a string or null, with a maximum length of 1024.

```json
{"reason": "Scheduled monthly rotation"}
```

Because `reason` is optional, an empty JSON body, `{}`, is valid too. Either way, the request must include the `anthropic-beta: mcp-tunnels-2026-06-22` header, because the Tunnels API is in research preview; it may change without a deprecation period.